**Claude Code mod error: `Input "size" is drawn twice; each takes its own key`. Meaning?**

Two `Input` elements in the tree returned by your mod's `ui.render` hook both use `"size"` as their `key`. The start of the message tells you the kind of element and the duplicated key, so search your hook for elements of that kind carrying that value. The general form ends `is drawn twice; each takes its own key`, whichever kind of element it names. Claude Code wants every one of them to have a separate `key`, so rename one, for example keeping `"size"` on the first input and using `"size-max"` on the second.